Students using a chemistry lab-report checker should get feedback based on the data files they uploaded, yet the developer has been writing "never look things up online" into the prompt and hoping it holds. Claude Managed Agents offers a configuration switch instead. The agent toolset, listed in the agent's `tools` array, accepts a `default_config` with a default permission policy and a `configs` list of per-tool settings. In the TypeScript SDK:

```ts
const agent = await client.beta.agents.create({
  name: "Lab Report Checker",
  model: "claude-opus-5-6",
  system: "You give feedback on lab reports.",
  tools: [
    {
      type: "agent_toolset_20260401",
      default_config: { permission_policy: { type: "auto" } },
      configs: [
        { name: "web_fetch", enabled: false },
        { name: "web_search", enabled: false },
      ],
    },
  ],
});
```

The two `enabled: false` entries turn off the `web_fetch` and `web_search` tools by name, while `default_config` sets the toolset's default permission policy to `auto`.